A freelance programmer is about to write the code that receives Zoom's notifications for a language school, and he has never seen one. Before parsing anything, he wants to know the outer shape of the message.

The webhooks reference in the Zoom plugin, a partner-built Claude plugin in anthropics/knowledge-work-plugins, shows a Zoom webhook event as a JSON object with three top-level fields. `event` holds the event name, such as `meeting.started`. `event_ts` is a number. `payload` holds the details.

```json
{
  "event": "meeting.started",
  "event_ts": 1234567890,
  "payload": {
    "account_id": "account_id",
    "object": {
      "id": "meeting_id",
      "topic": "Meeting Topic",
      "host_id": "host_user_id",
      "start_time": "2024-01-15T10:00:00Z"
    }
  }
}
```

He reads `event` first, since it identifies what happened, and branches on that value. He parses `event_ts` as a number rather than a string, then passes `payload` to the matching handler.